A developer tuning the Claude-powered support bot for a bicycle shop has run five rounds of prompt changes and now can't say which version was strongest. She had been treating the newest round as the winner, even though round four scored lower than round three.

The `/claude-api hillclimb` workflow addresses this with a small state file. Hill-climbing means running a fixed eval, reading failures, changing something and running again. In the record-and-report phase after each round, the loop updates `_state.json` with the round number. The `best` field in that file changes only if the round's test score beats the current best. If her round three scored 0.74 on the test set and round four scored 0.71, the round number advances to four while `best` keeps pointing at round three. The comparison uses the test score, so a higher train score does not move `best`.